**Q: Our Windows client logs Zoom Video SDK return values of 5 and 7 on different machines. What do the numbers from 4 to 7 stand for?**

These are `ZoomVideoSDKErrors` values, the SDK's error codes, as listed in the Windows "Common Issues" guide of the Zoom plugin for Claude. Code 5 is `Load_Module_Error`: a DLL failed to load, and you should check that the DLLs are present. Code 7 is `Invalid_Parameter`: a bad parameter was passed, so check for NULL pointers and check your HWNDs (window handles). Code 4 is `Memory_Error`, a failed memory allocation, for which the guide says to check system resources. Code 6 is `UnLoad_Module_Error`, a failure to unload a DLL, and the guide lists no solution for it.